**Where the ID goes when archiving a Claude API environment**

The environment to archive is identified in the URL, not in a JSON payload. Anthropic's curl examples for the beta archive call send no body at all, and the ones for api.anthropic.com and Google Cloud add `Content-Length: 0`. A string such as `env_011CZkZ9X2dpNyB7HsEFoRfW` sits between `/v1/environments/` and `/archive`:

```
POST /v1/environments/env_011CZkZ9X2dpNyB7HsEFoRfW/archive
```

That segment is the path parameter `environment_id`, the single path parameter that Archive Environment takes.